Lena, a site reliability engineer, wrote a Claude Code mod that starts a watcher on a deployment. She clicked **Stop** on a long turn, went to a meeting, and returned to find that Claude had heard nothing about what the watcher saw while she was gone. She starts drafting a fix in her mod.

The watcher is a monitor, background work that raises events into the session. In Claude Code v2.1.304 or later, when the user interrupts a running turn, a monitor that the mod already started keeps running. Until the user's next input, however, Claude Code drops the events the monitor raises.

This explains the silence: the monitor did not stop, but its events from that stretch were discarded. Unlike a dropped prompt, which a mod can submit again from a `turn.complete` hook, nothing can be done in the mod about these dropped monitor events.